**SMART Backend Services: token exchange and use**

In SMART Backend Services, the system-to-system pattern of SMART on FHIR, a client trades its signed JWT assertion for an access token at the token endpoint and then sends that token as a Bearer credential in FHIR requests. The fhir-developer skill in Anthropic's Claude for Healthcare plugin shows both steps in Python, where `assertion` is the signed JWT:

```python
response = requests.post(TOKEN_ENDPOINT, data={
    "grant_type": "client_credentials",
    "scope": "system/*.rs",
    "client_assertion_type": "urn:ietf:params:oauth:client-assertion-type:jwt-bearer",
    "client_assertion": assertion
})
token = response.json()["access_token"]

headers = {"Authorization": f"Bearer {token}"}
patients = requests.get(f"{FHIR_BASE}/Patient", headers=headers)
```